# Questions From a Capacity Review: Fast Mode and Claude API Server-Side Fallback

Server-side fallback lets the Claude API pass a refused request to another model, and each try on a model is an attempt. Teams that send requests with `speed: "fast"` often ask how those attempts affect cost and rate limits.

**Will a fallback attempt be charged at the fast price?**
Two conditions must both hold: the request sets `speed: "fast"`, and you have fast mode on the model that takes over. The attempt then runs at fast speed and is billed that way. When either condition is missing, or when the fallback model's fast mode rate limit has been reached, the attempt runs at standard speed. A `speed` value on the fallback entry itself takes precedence over this rule.

**Can one attempt use more than one unit of our requests-per-minute limit?**
Yes. If an attempt is refused at fast speed and runs at standard speed, the model's requests-per-minute limit is charged for two requests.

**We use `fallbacks: "default"`. Can we pin the fallback speed?**
No. With that setting, no entry is able to carry a `speed`. Controlling the speed of fallback attempts requires naming the fallback models yourself.

**How do we confirm the speed after the fact?**
The response reports it in `usage.speed`. Streams are the exception to watch. The field holds whatever value the first event carried, and if a fallback model takes over later in the stream, its speed is not exposed in any field. A dashboard built on streamed `usage.speed` therefore cannot show how fast those later fallback models ran.